Carlos, a budget analyst, has already used Claude on his new computer for two weeks and rebuilt one of his skills there under its old name. He is holding off on bringing over his older data for fear of overwriting the recent work.

Importing an export zip file in Claude Desktop for Claude for Government adds to the data on the new computer and replaces nothing. A skill, plugin, local MCP server, or memory note that already has the same name there stays as it is, so his rebuilt skill remains untouched. He can go to **Settings > Import & export**, select **Import**, and pick the file.

This differs from the fallback for organizations that don't allow the move. There, an IT administrator copies the data, and that copy does replace any Claude Desktop data already on the new computer.